A finance lead asks for a cheaper version of the company's Claude-powered IT helpdesk triage agent. The developer opens the prompt in an editor and begins tightening sentences, swapping "in order to" for "to" and merging bullet points.

That work is in the wrong order. To reduce prompt-driven cost in a Claude app, audit for instructions that trigger redundant actions before trimming words. The actions to look for are duplicate lookups, re-deliberation and unneeded tool calls. Cost scales with the extra actions a prompt causes, whereas inert text is nearly free when cached.

A better first pass reads each instruction and asks what additional work it makes Claude do, then checks transcripts for that work. Phrases such as "verify twice" (+48% per-case cost in measured evals) and "be maximally thorough" (+39%) are the type to flag. Changes are then confirmed on the agent's eval.